`#[Constrained]` is the attribute that the Anthropic PHP SDK uses to attach constraints to properties of a structured output class, meaning a PHP class from which the SDK derives the JSON schema for Claude's response. Its full name is `Anthropic\Lib\Attributes\Constrained`. The attribute sits above a property and takes named arguments such as `description`, `minimum`, `maximum` or `format`.

```php
use Anthropic\Lib\Attributes\Constrained;

#[Constrained(description: 'Age in years', minimum: 0, maximum: 150)]
public int $age;

#[Constrained(format: 'email')]
public string $email;
```